**Passing version, beta and workspace values when archiving a memory store**

A request that permanently archives a memory store (a container for agent memories) on the Claude API can carry a version string, a list of betas and a workspace ID. These travel in headers that the beta Archive a Memory Store endpoint marks as optional. The version string goes in `anthropic-version`, the array of AnthropicBeta values goes in `anthropic-beta`, and the workspace ID string goes in `anthropic-workspace-id`. The Claude Platform on AWS example request sends all three.